A game developer wants a sandboxed helper server to write freely in his current project but never in one particular folder. He needs to know where such rules are written.

Anthropic Sandbox Runtime (`srt`) takes its restrictions from `~/.srt-settings.json`. The file has a `filesystem` object, with keys such as `denyRead`, `allowWrite` and `denyWrite`, and a `network` object with `allowedDomains` and `deniedDomains`. The README's example matches his goal:

```json
{
  "filesystem": {
    "denyRead": [],
    "allowWrite": ["."],
    "denyWrite": ["~/sensitive-folder"]
  },
  "network": {
    "allowedDomains": [],
    "deniedDomains": []
  }
}
```

Here `"allowWrite": ["."]` permits writes in the current directory, and `"denyWrite"` names the folder to protect. When a sandboxed MCP (Model Context Protocol) server tries to write to `~/sensitive-folder`, the write fails with "EPERM: operation not permitted".